Values of `error.type` on a failed deployment run in Claude Managed Agents (beta) explain why a scheduled deployment's trigger could not create a session. They include `session_rate_limited_error` (rate limiting), `environment_archived_error`, `agent_archived_error` and `vault_archived_error` (archived resources), `vault_not_found_error` (a missing vault) and `unknown_error`. This TypeScript loop prints them.

```typescript
for await (const run of client.beta.deploymentRuns.list({
  deployment_id: deployment.id,
  has_error: true,
})) {
  console.log(run.created_at, run.error?.type, run.error?.message);
}
```